A systems administrator at a manufacturer has begun typing individual workstation addresses into a spreadsheet, one per row, because management wants Claude reachable only from company networks. After a few hundred rows, he wonders whether whole blocks of addresses can be submitted instead.

They can. IP allowlisting, available only on Claude Enterprise plans, supports CIDR ranges, a notation that describes a block of IP addresses in a single entry. Two examples of the format are:

```
10.0.0.0/8
2001:db8::/32
```

He can replace the spreadsheet with a list of CIDR ranges covering the plants, offices, VPN exit points and any other approved access points, then share it with his Anthropic Contact or the Anthropic Support team. The list has to be complete, since a missing range could lock users out of Claude.